Fatima coordinates training at a nonprofit. Two caseworkers say that they finished the same Claude Academy course, yet her overview lists it for only one of them.

Org reports in Claude Academy cover current members, and only for courses that count toward the organization. Each course counts toward the organization the learner was signed in with when the course was first added to their Academy history. That first addition happens either by enrolling on Academy or by importing history from Skilljar, the old course site at anthropic.skilljar.com, whichever happened first. The assignment stays unless the learner later moves the course.

The question for the missing caseworker is therefore how they were signed in at that first moment, not when they finished. For future courses, Fatima can ask staff to sign in with the nonprofit's Claude organization before enrolling or importing.